A router that sends support tickets to queues by matching a category string exactly can miss when Claude Haiku 5.5 returns `"Billing Issue"` for the allowed value `"Billing issue"`. Ignoring case in the comparison handles that, provided the schema doesn't also list a second value spelled the same apart from case. The advice covers string `enum` and `const` values in both JSON outputs and strict tool use, and it follows from enum value capitalization not being guaranteed in structured outputs on Claude 5.5 and earlier models, including Claude Mythos Preview.